**Worked example: a first session with the Endor Labs Agent Kit**

A developer has installed the Endor Labs Agent Kit plugin in Claude Code on a machine that has never had `endorctl`, the Endor Labs CLI. The plugin automates the installation, authentication, and configuration of that tool, and its setup skill guides the onboarding from start to finish.

**Checking and downloading.** The skill first looks for an existing `endorctl` installation. It finds none on this machine, so it downloads the CLI automatically. The download applies only when the tool is missing.

**Namespace and sign-in.** Next the skill collects the developer's Endor Labs namespace and then authenticates.

**Scanning.** The final stage of the flow is running security scans. The setup skill fetches current scan options from the Endor Labs documentation, so that the latest flags and capabilities are available to the developer.

**Moving to another namespace.** Later the developer wants a different namespace to be the active one and types a prompt of this form:

```
switch to namespace my-company.my-project
```

The value `my-company.my-project` is an example, and the developer replaces it with the real namespace.

This session was interactive, with a person present at each step. The plugin's marketplace listing states that special handling is also included for non-interactive sessions and for multi-tenant environments.